# Handover note: resuming a paused hill-climb

You are picking up the eval hill-climb on our Claude-powered invoice summarizer. We change the app one round at a time and score it on a fixed eval. The loop has been idle for two weeks, which affects how the next round should be measured.

**Verify the fingerprint first.** The baseline (the score of the unmodified app) was saved with an environment fingerprint, a record of details such as repo commit, lockfile hash and model id. Compare it with the current environment now, and again ahead of every later run. Any difference breaks the comparison with the baseline, so the baseline has to be retaken.

**Do not gate on the old number, even if the fingerprint matches.** Identical code often scores a few points apart on different days. Score a no-change control next to the candidate and judge the candidate against that control. Our pipeline generates an artifact through a stochastic build before scoring, so the control must repeat the build as well; repeating only the scorer would miss that variation.

**Use the control's by-product.** Re-running unchanged code estimates, at no extra cost, how often cases flip in the same environment. That flip rate is noise, and the threshold for keeping a change must not sit inside it.

**The next change is already chosen.** The product owner named a specific fix before the pause. When the user names the fix, or the previous result points straight at one, no analyzer subagent is spawned to read transcripts. Write the change into `vN/change.md` for the new round yourself, apply it and run.